**When I ask Claude to condense my agent's conversation, what goes in that request? Can I drop the system prompt and tools, since it's only summarizing?**

Keep them. For server-side compaction in the Claude API, which replaces older messages with a summary Claude writes, you send one extra request containing:

- the setting `compaction={"type": "summarize"}`
- the whole conversation as `messages`
- the same system prompt as the agent's other requests
- the same tools as the agent's other requests

The system prompt and tools are there so Claude knows what the agent is working on when it writes the summary. Because the feature is in beta, the request also needs the beta header `compact-2026-09-04`. The API answers it with a single compaction block holding the summary, not with a normal reply.